A computer science lecturer at a large university has four hundred exams to mark and a queue of students who want help late at night, when no staff member is around. She asks a colleague whether any company builds software for both problems.

Her colleague mentions Pensive, a small education company in North America that uses the Claude Platform to build AI teaching assistants for higher education. Two of its products match her two problems. The AI Grader handles the marking side, and Pensive's Claude case study says it cuts grading time in half. The AI Tutor handles the late-night side, giving students a personalized learning experience 24/7. Both products are built with Claude, and the case study places the tutoring at top universities.